**Q: If a teacher later asks for a different exit-ticket prompt, I assume the `k12-lesson-plan-creation` skill has Claude change `lesson.json` before touching any document. Right?**

Yes. `lesson.json` is the file that holds a lesson's content in this skill from Anthropic's anthropics/k12-teacher-skills repository, and every document in the package is made from it. The skill tells Claude that every later content change goes into `lesson.json` first, so a new exit-ticket prompt lands in that file before it reaches the lesson plan or the student page. The same instruction forbids the shortcut of re-typing lesson content into a document from memory.